**About to link the AWS account behind our Bedrock traffic. We don't need Enterprise Frontier Safeguards, just zero data retention. Normal portal flow?**

Stop before you click. Either one changes the starting point: if you want Enterprise Frontier Safeguards or zero data retention (ZDR) for an AWS account, always start its link from AWS. The usual route, where an admin or owner begins under **Linked accounts** in Anthropic's Verification Portal, isn't the one to use here. Ask your Anthropic account team how to start from AWS.

Getting this right the first time matters, because you can't unlink an account yourself. The link is what lets Anthropic tie the user profile IDs on your Amazon Bedrock requests to the user profiles you created for your end customers.